The material-contract-schedule skill in Anthropic's claude-for-legal corporate-legal plugin notes two factors beyond the wording of a purchase agreement's Material Contract definition. Deal structure (stock, asset or merger) can change how a prong, one condition of the definition, is interpreted. Regulated-industry overlays (healthcare, defense, financial services, telecom, government contracting) can add consent requirements that live outside the agreement. If a deal involves such an overlay, the skill tells Claude to research the applicable anti-assignment or novation rules, for example federal contracts, government contracting novation or sector-specific consent statutes, and to cite the controlling rule.